A developer who maintains a recipe-planning app wants the newest 1.x release of the `anthropic` Python SDK, but `pip` in her container keeps installing the last 0.x release. Her `Dockerfile` still starts from `python:3.9`.

Version 1.x of the SDK requires Python 3.10 or later. On Python 3.9, `pip` simply keeps resolving 0.x, so nothing breaks, but nothing upgrades either. The fix starts with finding every place where the project still declares or tests 3.9 as its minimum version, called the Python floor.

She searches for `requires-python`, `python_requires`, `python-version`, `py39` and `3.9` in dependency manifests, CI config, `tox.ini`, `noxfile.py`, `.python-version` and `Dockerfile`:

```bash
rg -n -F -e requires-python -e python_requires -e python-version -e py39 -e 3.9 \
  pyproject.toml tox.ini noxfile.py .python-version Dockerfile
```

She also checks her CI files, then proposes the floor bump and the CI-matrix change as their own hunk.